An IT help-desk bot at an architecture firm handles lost-laptop reports. When an employee's device goes missing, the bot's developer wants it to end that person's Claude sign-ins. Her current workaround removes the employee from the organization and invites them back the next day.

The Admin API has a more direct operation for Claude Enterprise (claude.ai) organizations: it can sign a member out of Claude everywhere. The capability arrived on November 5, 2026, is in beta, and comes with a beta header for the request.

Membership is untouched by the sign-out. The employee stays in the organization and can sign in again, for example from a replacement laptop, so the remove-and-reinvite step goes away. There are some things the request doesn't end, and the developer should review those before treating it as the bot's only response to a lost device.